**I copied the instructions from three Agent Skills into one called `sales-operations`. The text is identical, so can I retire the originals today?**

Not on the strength of matching text. For enterprise Agent Skills, evaluation results are what justify a merge. Evaluate `sales-operations` itself and compare the results with those of the narrow Skills it is meant to replace, for example `formatting-sales-reports`, `querying-pipeline-data`, and `updating-crm-records`. Swap it in only when its evaluations confirm equivalent performance.

If the combined Skill falls short of what the individual Skills achieved, the condition for merging hasn't been met, and the narrow ones should stay in place. Copying instructions doesn't demonstrate equivalence, because the merged Skill has its own name and description and has not yet been measured.